Percentage rollouts, attribute-based rules, segment targeting, and guarded rollouts can all be enabled when deciding which variation of a LaunchDarkly config serves to which users. That decision is expressed in config targeting rules. Claude sets those rules up with `configs-targeting`, a skill included in the LaunchDarkly plugin from the Claude plugin marketplace.